A freelancer builds menu-translation agents for several restaurant clients, each with a different cloud account. She is filling in a shared configuration file and needs two things: the string that opts in to the hosted agent feature, and the list of places where it is offered.

The feature is Claude Managed Agents, and its beta header is:

```
managed-agents-2026-04-01
```

Its status is beta on all four supported platforms:

- Claude API
- Amazon Bedrock
- Claude Platform on AWS
- Claude Models on Google Cloud (Anthropic managed)

The two AWS entries are separate offerings. Through Amazon Bedrock, AWS operates the service, and setup follows AWS's documentation. On Claude Platform on AWS and on Claude Models on Google Cloud (Anthropic managed), Anthropic operates it. She should tell every client that the feature is in beta, whichever platform they use.